Lena walks her dog for forty minutes every evening and wants to rehearse for a job interview along the way. She has the Claude app on her iPhone but sees two small icons in the message box and isn't sure which one starts a back-and-forth spoken conversation.

The feature she wants is voice mode, in which she speaks to Claude and hears its responses. On mobile (iOS and Android), it starts like this:

1. Open the Claude app.
2. In the text input field, tap the voice mode icon, which is the sound wave symbol next to the microphone icon.
3. Choose a voice.
4. Start speaking to begin the conversation.

Voice mode is a beta feature available on the Free, Pro, Max, Team, and Enterprise plans, and it is built to work best from a phone like Lena's.